Quality Supervisor, a Claude marketplace plugin for Qase, covers seven areas of QA work according to its listing. These are coverage gaps, failure triage and root-cause, flakiness vs. regression, release-readiness gating, a visual quality pulse for any period, branch impact analysis with a regression checklist, and linking autotests to Qase cases by meaning. All of this is driven through the Qase MCP server.